A session in Claude Managed Agents (beta) supports up to 500 skills, the reusable, filesystem-based resources that give agents domain expertise. The count covers every agent in the session together and is deduplicated, so a skill attached to several of the session's agents counts only once toward the 500.